A freight forwarder automates data entry in an old desktop booking system with a computer use agent. Since moving it to Claude Fable 5.1, the team sees long sessions take more turns, with fewer actions grouped in each response than the earlier model produced.

This matches a known behavior. Claude Fable 5.1 may issue fewer parallel tool calls, meaning several calls in one response, than earlier models. It shows most in long agent loops where the next reads are only implied: computer use, custom coding agents, and bash and text editor harnesses. The fix is in the prompt: add an instruction to batch independent tool calls. When a batch of computer use calls comes back, run them in order and stop at the first failure.

The forwarder's rate-quote endpoint needs no change, because standard function calling on Claude Fable 5.1 is unaffected.